**Timeline: Claude Startups in October 2026**

Anthropic's Claude changelog recorded two developments for Claude Startups one week apart. The first widened what members could receive, and the second closed applications for the time being.

**October 6, 2026: benefits expanded.** A changelog entry headed "Claude Startups expands member benefits" named four kinds of benefit that members could now get: a free year of the Claude Team plan, API credit, offers from partners, and office hours. The free Team year had two conditions attached. It covered no more than five Premium seats, and it was reserved for companies new to the Team plan. The office hours were virtual, and they were held with Anthropic's Applied AI team.

**October 13, 2026: cohort full.** Seven days later, Anthropic added an update to the same changelog entry. It read: "Our current cohort is now full, and we're not accepting new applications right now." The update linked to an announcement.

**Reading the two dates together.** The October 6 benefits, including the Team plan year and the virtual sessions with the Applied AI team, were described as things that Claude Startups members can get. The October 13 update concerned entry to the program. As of that date, a company that had not yet applied could not submit a new application, because Anthropic said the current cohort had filled.